The Claude Skills Cookbook is installed by cloning Anthropic's repository, entering its `skills` folder, creating a virtual environment, installing dependencies, configuring the API key and launching Jupyter. The virtual environment is a recommended step, and Windows users activate it with `venv\Scripts\activate`. After `.env.example` is copied, the new `.env` file must be edited to add `ANTHROPIC_API_KEY`.

```bash
git clone https://github.com/anthropics/claude-cookbooks.git
cd claude-cookbooks/skills
python -m venv venv
source venv/bin/activate  # On Windows: venv\Scripts\activate
pip install -r requirements.txt
cp .env.example .env
# Edit .env and add your ANTHROPIC_API_KEY
jupyter notebook
```